# Briefing: How the anthropics/healthcare Repository Is Organized

**Subject.** The GitHub repository anthropics/healthcare is home to the Claude for Healthcare plugin, which is provided under Anthropic's terms of service.

**Top level.** The README's layout shows four entries:

- `.claude-plugin/marketplace.json` is the marketplace file.
- `plugins/healthcare/` is the plugin itself.
- `servers/` holds source for customer-hosted MCP (Model Context Protocol) servers, runnable with npx/uvx.
- `managed-agents/` holds agent.yaml templates for the Managed Agents API.

**Inside the plugin folder.** Under `plugins/healthcare/` there are three directories, each with its own role. Procedures that Claude reads go in `skills/`. Specialists for narrow judgments go in `agents/`. Pipeline jobs go in `workflows/`, and they are run via `/workflows`. Next to these directories sits `.mcp.json`, the file from which the plugin references its MCP servers.

**Local servers.** Not every server connected to the plugin is hosted. Contracts Analyzer and FHIR are listed without a URL because they are bundled with the plugin and run locally over stdio (standard input and output).

**Planned, according to the README.** Servers for customer-private data, with FHIR and claims feeds given as the examples, "will live in `servers/` as runnable packages." That statement is about the future, and it is separate from the FHIR server listed as bundled with the plugin.